**When MCP enum values need display names**

Whether a user can comfortably read the raw values decides which kind of enum fits in the Model Context Protocol (MCP) design from SEP-1330 (created 2025-08-11). Values such as "Red" and "Green" display well, so they need no extra labels, and the proposal calls that form an untitled enum. Values such as "opt_a" and "opt_b" make poor labels, so each one may be given its own title for display, and that form is a titled enum. Later protocol changes are covered by the current MCP specification, not by SEP-1330.